**A colleague told me the Helm install for Claude Platform MCP tunnels forces you into Workload Identity Federation, and Docker Compose is the manual-only route. True?**

No, those are two independent choices. For MCP tunnels (a research preview on Claude Platform), the deployment option depends on where the tunnel stack runs: Docker Compose puts it on a single host, and Helm puts it on a Kubernetes cluster. How the stack gets its credentials is a separate decision. Programmatic access, the recommended flow, uses Workload Identity Federation so that the stack fetches the tunnel token and registers a CA certificate automatically. In the manual flow, you handle the token and certificate yourself. Helm and Docker Compose each support both flows.